**Pitfall notes: forgetting the container in Claude API code execution turns**

Code execution on the Claude API returns a `container` field in its responses, and two different follow-up requests depend on that container's ID. A helper that forwards only `messages` and `tools` mishandles both.

**Case one: the response stops with `pause_turn`.** The API has paused a long-running turn, and you continue it by returning the paused response. If that response includes a `container`, send its ID along. A continuation without the ID runs in a new container, so a file written earlier in the turn is no longer there.

**Case two: programmatic tool calling.** Here code inside the `code_execution` tool calls one of your client tools, the tools your own code runs. The response contains a `server_tool_use` block with no result yet and a client `tool_use` block whose `caller` field names the `code_execution` block that issued it. The code has started and is waiting. To resume it:

- Run the client tools.
- Send a user message containing only `tool_result` blocks, one for every `tool_use` block in the response.
- Keep the `tools` array as it was.
- Pass back the `id` from the response's `container` field.

The message itself matches the one used when Claude directly calls a server tool and a client tool in parallel and the server tool is deferred. In that flow, dropping the waiting tool from `tools` yields a 400 ending, for web fetch, ``but no `web_fetch` tool was provided``. With programmatic tool calling, your results resume running code and do not launch a deferred tool. Expect the `code_execution` result block only after the code finishes, possibly after more than one round of results.